A recurring job that renews an MCP tunnel's server certificate on Claude Platform (research preview) would, with default settings, issue a new certificate on every run. A 30-day threshold changes this: runs do nothing as long as the current certificate has over 30 days left, so a fixed schedule is safe. Thirty days is `720h`, which gives the command `setup renew-cert --renew-before=720h`.